Retired models affect a Claude Managed Agents (beta) scheduled deployment whether the model is used by the deployment's agent version, by its advisor, or by an agent that it lists. The next cron trigger records a run with `error.type: "unknown_error"` and pauses the deployment. Claude Platform on AWS behaves differently: the deployment remains active, and every scheduled trigger records a `session_creation_rejected_error` run until the agent is updated and the deployment is moved to the agent's latest version.